**Structured outputs on Opus, Sonnet and Haiku**

Structured outputs, Claude's stable feature for replies that match a JSON schema, supports these models from three families:

- **Opus:** `claude-opus-5-6`, `claude-opus-5-5`, `claude-opus-5`, `claude-opus-4-8`, `claude-opus-4-7`, `claude-opus-4-6`, `claude-opus-4-5-20251101`
- **Sonnet:** `claude-sonnet-5-6`, `claude-sonnet-5-5`, `claude-sonnet-5`, `claude-sonnet-4-6`
- **Haiku:** `claude-haiku-5-5`, `claude-haiku-4-5-20251001`

That is seven Opus, four Sonnet and two Haiku model IDs. Some Fable and Mythos models are supported too.